**One thread, one sandbox in Claude Tag**

Each Slack thread in Claude Tag is its own session, and each session gets its own sandbox, the isolated place where Claude does the work. Since replies within a thread continue that thread's session, parallel tasks should go in separate threads. The pattern matches what Claude Code users do when they open separate terminal tabs for separate jobs.